**Q: I'm an admin on an Enterprise plan and we have Claude Tag in Slack. Is there any record of when Claude first shows up in a channel?**

The Compliance API has one. The Claude Code 2.1.340 release of December 8, 2026 added, for Claude Tag, a Compliance API record created when Claude is first added to a Slack channel or first used in one. The record includes Slack IDs. It was added for Enterprise plans, so your plan meets the condition.